**Q: A colleague says MCP removed the sampling types in the 2026-07-28 spec. Our server still sends model preferences. Are they gone?**

They are deprecated, which is different from removed. As of Model Context Protocol (MCP) version 2026-07-28, SEP-2577 deprecates three types you are likely touching: `CreateMessageResult` (the client's reply to a `sampling/createMessage` request), `ModelPreferences` (the server's advisory preferences for model selection) and `ModelHint` (a hint used in model selection, such as a model name). All three remain in the specification for at least twelve months, and the 2026-07-28 schema still defines their fields and rules. MCP's deprecated features registry is the place where these deprecations are tracked, so consult it when planning how long your server depends on them.